**Worked example: turning meeting notes into GoHighLevel tasks**

This example uses Task Manager for GoHighLevel, a plugin from the Claude marketplace. It includes the Makebox Ghl connector, which connects to mcp.makebox.ai, and a set of skills for particular kinds of request. Suppose a user has notes from a meeting that contain two customer follow-ups and one item for a project.

**Step 1: the follow-ups.** The user pastes the notes into the chat and asks to add the follow-ups as to-dos. This matches add-tasks, which is meant for requests such as "remind me" or "add a task or to-do". Meeting notes are one of the three inputs that it accepts, beside plain words and a message, and it can add several tasks as well as one. Each task has a customer, date, time and owner, and the tasks are added after approval.

**Step 2: the project item.** This part depends on Project Management being on in the user's GoHighLevel location. If it is, project-boards can show the spaces, lists and columns. After approval, it can add the project task, assign it, comment on it, and later move it to another column or list.

**Step 3: anything else the meeting raised.** The notes might also mention a deal or an email. According to its listing, the plugin gives access to every MakeBox tool for GoHighLevel rather than task tools alone: more than 700 actions spanning deals, emails, contacts, conversations, calendars, workflows, invoices, social posts and more.